**Q: I assumed I should bake the Agent Proxy binary into my container image, but I can't work out how. What goes in the image?**

The image holds Claude Code v2.1.352 or later, not the proxy's binary. For the self-hosted Agent Proxy (public beta) in a Kubernetes pod, the `run` command downloads the proxy binary at start and puts it in `$XDG_DATA_HOME`. The example image starts that command like this:

```dockerfile
ENTRYPOINT ["/usr/local/bin/claude", "self-hosted-agent-proxy", "run"]
```

Check the permissions along the `$XDG_DATA_HOME` path. The `run` command refuses any folder on that path that another user can write. The top folder of a Kubernetes `emptyDir` volume is one such folder, so `run` refuses it.